**Where the input text goes in a batch request: a short lesson**

A job for Claude's Message Batches API is a list of `Request` objects, each pairing a `custom_id` with Messages API parameters. In the Anthropic Python SDK, the placement of the input text depends on whether the requests share it.

When every item is a different short text, it belongs in the user message. Bulk sentiment labeling with Claude Haiku 5.5 works this way, with one request for each text:

```python
Request(
    custom_id=f"classify-{i}",
    params=MessageCreateParamsNonStreaming(
        model="claude-haiku-5-5",
        max_tokens=1024,
        output_config={"effort": "low"},
        messages=[{
            "role": "user",
            "content": f"Classify as positive/negative/neutral (one word): {text}"
        }]
    )
)
```

When all requests concern one large document, it can go into the system prompt and be shared through prompt caching. The list of blocks is defined once, outside the loop that builds requests, and the document's block carries `cache_control`:

```python
shared_system = [
    {"type": "text", "text": "You are a literary analyst."},
    {"type": "text", "text": large_document_text, "cache_control": {"type": "ephemeral"}}
]
```

Each request then includes `system=shared_system` among the arguments of its `MessageCreateParamsNonStreaming`.

In either arrangement, outputs have to be connected to inputs afterwards. Taking the index `i` from `enumerate()` and embedding it in the ID solves this, since `classify-2` can only refer to the third text. While reading results, the script saves each answer as `results[result.custom_id]`, and it finishes by walking through `sorted(results.items())` to print ID and answer together.